# Worked Example: Rewriting the Opening Line of a Meal-Plan Prompt

This example comes from the Claude Academy course "Claude with Amazon Bedrock," where a prompt asks Claude to plan food for an athlete and the output is given an evaluation score.

**The starting prompt**

```
What should this person eat?
```

This is a weak opening. It is a question, and it names neither the form of the answer nor any limits on it.

**The revised prompt**

```
Generate a one-day meal plan for an athlete that meets their dietary restrictions.
```

**What the new line tells Claude**

The rewritten sentence answers three things immediately:

| Element | Value in the revised line |
|---|---|
| Action to take | generate |
| Thing to create | a meal plan |
| Key constraints | one day, for an athlete, considering restrictions |

**The measured effect**

In the course's example, the evaluation score moved from 2.32 to 3.92. That gain came from just restructuring the opening line so that it was clear and direct. The two numbers belong to this one meal-plan example.

**Why the edit targets the first line**

The course describes the first line as the most important part of an entire request to Claude, because it sets the stage for all the text that comes after it. Getting that line right can improve results dramatically, which is why the revision here puts the action, the output and the constraints into the very first sentence.